**Q: When a subagent starts in Claude Code, what does it know? Does it see my CLAUDE.md?**

Usually, yes. You or Claude spawns a subagent on demand, and it starts with fresh, isolated context that includes:

- its own system prompt
- the full content of skills listed in its `skills:` field
- CLAUDE.md and git status
- whatever the lead agent passes in the prompt

There are two exceptions for CLAUDE.md. The built-in Explore and Plan agents start with neither CLAUDE.md nor git status. An agent whose definition sets `omitClaudeMd` starts without the user, project, and local CLAUDE.md files. A fork is a separate case, because it loads the parent's conversation so far, system prompt, and tools instead.